**Long conversations without tools: shrinking the history yourself**

By turn 50 of a chat, an application that never trims its history is sending all 50 exchanges on every Claude API call. The Anthropic Python SDK's `compaction_control` parameter works with `tool_runner` for agents with tools, so a plain chat needs its own logic: track token usage per turn, request a summary from Claude when usage crosses a limit, swap the message list for the summary, and carry on from there. The Claude Cookbook (November 2025) calls this pattern manual compaction in a chat loop. Developers on Opus 4.6 are advised to use server-side compaction.